**Add connector and Discover tools in Claude for Government**

Add connector, on the Connectors card in Claude for Government, creates a connector that lets Claude reach a system of the agency's own. The administrator gives the connector a name, enters the address of its server, and picks how Claude authenticates. Discover tools then queries that server for the tools it offers. When the administrator's browser has no route to the server, the tool names can be typed in manually on the following step.